**Q: I lead an engineering team, and I'd love to hear from companies outside Anthropic. Am I right that Spotify spoke at Code with Claude London? Did any other customer present?**

You're right about Spotify, and Base44 presented too. At Code with Claude London on May 19, 2026, Niklas Gustavsson of Spotify gave a talk titled "Coding is no longer the constraint: Scaling devex to teams and agents at Spotify." The Base44 session, delivered by Gabriel Grinberg and Yoav Orlev, was called "From one person to 80: Scaling a hypergrowth engineering org with Claude Code." Both customer talks are among the 24 recordings that were made available to watch after the event ended.